After moving in together, Hana and her partner suspect they are paying for subscriptions that neither of them uses. Hana, who works as a surveyor, also wants to label shared purchases and stop sorting everything by hand.

Five tools in Era Context, a plugin in the Claude marketplace for managing personal finances using Claude, carry the prefix transactions:

```
transactions__list_transactions
transactions__list_recurring_charges
transactions__list_spending_categories
transactions__manage_automation_rules
transactions__manage_transaction_tags
```

Three names use the verb list, covering transactions, recurring charges and spending categories. Two use the verb manage, covering automation rules and transaction tags. For the forgotten subscriptions, the name that fits is `transactions__list_recurring_charges`. For labels it is `transactions__manage_transaction_tags`, and for the manual sorting the closest name is `transactions__manage_automation_rules`. The Era Context listing separately states that users can "Set up automations."